**How does the Claude SDK tool runner decide what goes into the summary request? I never give it separate settings.**

It derives the on-demand compaction request (beta `compact-2026-09-04`) from the parameters you created it with, minus two groups of fields.

First, it omits `context_management`. The runner can't compact at all while that field holds a compaction edit, so stick to one kind of compaction per runner.

Second, it omits the output controls that the API rejects on a summarization call: `stop_sequences`, `output_config.format`, and a `tool_choice` of type `any` or `tool`. Those are sent again on later requests, so your regular turns keep them.

Should one of those output controls still trigger a 400 error on the compaction request, upgrade to the latest version of your SDK.